An engineer building a spreadsheet assistant sketches a handler that locks an account when a notice says a restriction started and unlocks it when one says it ended. If the two notices swapped places in transit, the account would stay locked by mistake.

That swap is possible. User profile events from organization webhooks, in beta on the Claude API, might arrive late or out of order. Base decisions on the profile's current state instead of arrival order.

On either `user_profile.enforcement_action_opened` or `user_profile.enforcement_action_resolved`, call `GET /v1/user_profiles/{id}` with the event's `data.id` and act on `enforcement_status`. This works because an event goes out only after the profile shows the change, so the retrieved profile reflects that change or a later one.

Delivery of these two events isn't live and Anthropic doesn't send them, so this design is preparation.